Before checking each record of Anthropic's access, a restaurant point-of-sale vendor's tool downloads raw log data just to learn which format the record was stored in. The developer would like to drop that step.

It can go. In the Access Transparency transparency log (beta, Compliance API), each event is a leaf entry that starts with a version byte. Neither the Activity Feed nor the proof endpoints reveal that version; it shows only in the leaf's own bytes inside an entry bundle (`GET /v1/compliance/transparency_log/tile/entries/{index}`). A verifier can work without it. It notes which optional fields the served event has as strings, then rebuilds the entry under each version that includes all of them and under no other. With no optional field present, every version qualifies. The event verifies when its inclusion proof, the evidence that a leaf is in the log, matches the leaf hash of any rebuilt candidate.